The Java and PHP SDKs for the Claude API write the parallel-call switch as `disableParallelToolUse`. It is the `tool_choice` flag that, when `true`, turns off parallel tool use (multiple tool calls in one response). Other SDK languages spell the same flag differently:

| SDK | Spelling |
| --- | --- |
| Python | `disable_parallel_tool_use` |
| Java | `disableParallelToolUse` |
| PHP | `disableParallelToolUse` |
| C# | `DisableParallelToolUse` |
| Go | `DisableParallelToolUse` |